`secret_name` belongs to the `auth.environment_variable` configuration of the `anthropic_beta_vault_credential` resource in the Anthropic Terraform provider. It is a string giving the name of the environment variable. The name is immutable after the credential is created and cannot be updated in place, so changing it replaces the resource: Terraform destroys it and re-creates it. The values below are placeholders.

```terraform
auth = {
  environment_variable = {
    secret_name             = "EXAMPLE_SECRET"
    secret_value_wo         = "example-secret-value"
    secret_value_wo_version = 1
  }
}
```